An insurance claims bot that drives a desktop application starts returning 400 errors on the Claude API as soon as its developer switches the model to Claude Opus 5.5. The request still declares `computer_20251124`, the earlier beta tool for computer use.

Claude Opus 5.5 accepts only the computer toolset on the Claude API and Google Cloud, and `computer_20251124` returns a 400 on both. Amazon Bedrock still accepts the earlier tool for this model. The fix on the Claude API is the GA entry, sent with no beta header:

```json
{"type": "computer_toolset_20260801"}
```

The agent loop changes too: calls are named after member tools such as `screenshot`, and each `tool_result` echoes `"toolset_name": "computer"`. Claude Opus 5 accepts both forms, so the developer can test the request and agent-loop changes there before moving to Claude Opus 5.5.